**What `microsoft365.mcp.claude.com` is in Claude Desktop on 3P traffic**

Connections from Claude Desktop on third-party (3P) to `microsoft365.mcp.claude.com` go to a connector service run on Anthropic's hosting. That hostname is the value the setup steps use, and the app takes the actual host from the `url` field in the connector's entry. The feature behind the traffic is the remote Microsoft 365 connector, which is optional and counts among the features that add Anthropic connections once enabled.